**Telling an MCP server which directories or files to use**

A new Model Context Protocol (MCP) implementation that needs to pass directories or files has three recommended options. It can send them as tool parameters, refer to them through resource URIs, or set them in the server's configuration. These options take over from the client feature called roots. MCP deprecated roots as of protocol version `2026-07-28`, and the feature is scheduled to be removed, so new work should not depend on it.